`ant auth print-credentials --profile admin --access-token` supplies the `org:admin` token to export after an interactive admin sign-in to Claude Platform with the `ant` CLI:

```bash
unset ANTHROPIC_API_KEY
ant auth login --profile admin --admin
export ANTHROPIC_AUTH_TOKEN=$(ant auth print-credentials \
  --profile admin --access-token)
```

Within that shell, the Anthropic SDK and the `ant` CLI send the exported token on every call, whichever profile is active. The `unset` line comes first for a reason: while `ANTHROPIC_API_KEY` is set, both use the key and not the token.